A logistics-planning startup has a freight client who is about to choose where its storage bucket will live, going by whichever region is closest to its office. The startup's developer wants to avoid a choice that has to be redone.

When a customer holds their own bucket under Enterprise Frontier Safeguards (EFS), a beta feature of Claude Platform, two checks come before the region decision, and the startup sends both to the client. For Amazon S3, it sends the list of supported AWS regions and the check for an AWS organization policy that blocks Anthropic. For Google Cloud Storage, it sends the supported Cloud Storage regions and the organization policies to check. The freight client then picks a region from the supported list for its cloud and gives that region to the startup with the new bucket name.